`anthropic.claude-opus-5-5`, `anthropic.claude-opus-5`, `anthropic.claude-sonnet-5-5` and `anthropic.claude-haiku-5-5` are the IDs of Claude Opus 5.5, Claude Opus 5, Claude Sonnet 5.5 and Claude Haiku 5.5 in Claude in Amazon Bedrock. The `bedrock-mantle` endpoint supports all four, yet none of them is listed among the models open to all Amazon Bedrock customers. Amazon Bedrock defines access criteria model by model, and the criteria for these four appear under Amazon Bedrock model access in the AWS console.